A shift supervisor would like the morning numbers posted straight into the crew's chat channel and asks the IT administrator whether the plant's assistant can do it. For a plant using the Claude for Manufacturing plugin with Microsoft Teams, the known-systems registry gives a clear limit.

Microsoft 365 is listed there as Tier 1 on the plugin's access tiers and is one of its supported systems, reached through an Anthropic connector. That connector is read-only by default. Write access is an admin opt-in, so an administrator has to choose to allow it. The registry also states that there is no Teams write path, which rules out posting to the channel through this connector. The setup step itself is to enable the Microsoft 365 connector in Claude's connector settings, which covers documents, mail and the export folder.